# Incident review: a workspace tidy-up stopped a scheduled deployment

**Background.** The team runs a weekly summary agent through a scheduled deployment in Claude Managed Agents, and receives webhooks (beta) for agent, environment and deployment changes.

**What happened.** An engineer archived an environment that looked unused, and the endpoint received `environment.archived`. A script archived it a second time, which sent nothing, since re-archiving an archived environment emits no event. The deployment depended on that environment. Its next scheduled run failed, and `deployment.paused` arrived: an archived environment, like an archived subagent, is an unrecoverable error that pauses a deployment automatically. Recoverable failures, rate limits among them, leave it unpaused.

**Why diagnosis was slow.** The engineer started a manual run and waited for `deployment_run.started`. Manual runs emit no `deployment_run` events; only scheduled runs do. The endpoint was also not subscribed to `deployment_run.failed`, which marks a scheduled run that created no session. That event carries the run ID in `data.id`, the same value as in the run's `deployment_run.started`, and fetching the deployment run returns the error details.

**Actions.**

- Subscribe to `deployment_run.failed`, and to `deployment.unpaused` to confirm that a schedule has resumed.
- Watch `agent.archived` and `agent.deleted`, which track agent resources in the workspace. Archiving an agent archives its deployment and sends `deployment.archived`. Deleting the agent is slower to show: a scheduled deployment is archived at its next scheduled run, and an unscheduled one is not archived automatically.
- Record that `agent.updated` signals a newly published version only, and that `environment.updated` needs at least one changed field.